**A conversation at the whiteboard about summarizing an agent's history**

Two engineers were discussing a research agent on the Claude API whose histories had grown long. They planned to use on-demand compaction, a beta feature enabled by the `compact-2026-09-04` header.

"Who decides when the summary happens?" the newer engineer asked.

"Our code does. We choose the moment and send one request with the `compaction` parameter. Claude summarizes the conversation, and we continue from that summary."

"The agent has a tool that writes to our ticket system. Should I strip the tools from that request so that nothing fires?"

"Leave them in. The summarization call reads the tool definitions, but it never runs a tool. You should also send the same tools and the same system prompt that the rest of the conversation uses."

"So the summary isn't produced by some separate configuration on the server?"

"The call takes its setup from the request. It uses the model, the system prompt, the tools and the thinking settings that we send."

"If thinking is enabled, do I have to filter thinking out of the result?"

"There is none to filter. The response's `content` holds exactly one `compaction` block, with no thinking and no reply beside it."

"And if the last message in the history is a question from the user?"

"It stays unanswered in that response. A compaction request is separate from the conversation turns, so you get the summary in place of a reply. Don't route that response to the screen as though it were the agent's answer."